**Q: We have both HubSpot and Zoho CRM. Wouldn't Anthropic's Small Business plugin give better answers if it combined them?**

No. The plugin is written to avoid that. In the GitHub repository anthropics/knowledge-work-plugins, the file `small-business/shared/crm-of-record.md` sets the "one CRM of record" rule: a business has one CRM (its customer relationship management system), and the plugin's skills read that one, not two blended together. It is the same rule the plugin applies to the ledger.

The file names three harms that come from merging. Two CRMs merged produce duplicate contacts, they double-count the sales pipeline, and they yield a call list with the same person on it twice.